Raghu Chandra, listed as Independent, and Yannj_Fr of MCPApps Builders both hold the role of Facilitator, with a 6-month term each, in the Model Context Protocol group that collects enterprise deployment requirements. That group is the MCP Enterprise Interest Group, and these two facilitators make up the leadership named in its charter.